# FAQ: MCP servers in Claude Desktop on 3P

These answers apply to Claude Desktop on third-party (3P).

**I need a remote MCP server. Where do I add it in settings?**
The app's settings don't let users add remote MCP servers. An administrator can give users a connector by adding a managed MCP server, setting up sign-in for it, and allowing MCP Apps.

**Can I install a `.mcpb` file?**
No. Files ending in `.mcpb` are desktop extension files, and users can't install them.

**Which MCP servers can I add in settings?**
Local ones, unless your administrator has restricted that. Open **Settings > Developer**. When that page doesn't exist in your app, open **Settings > Desktop app**, click **Manage** beside **Extensions**, and scroll until you reach **Local MCP servers**.

**As an administrator, can I assume that users have no remote servers other than mine?**
No. A plugin that a user installs can bring remote servers with it.

**Why does a Code session have servers that aren't in the app's settings?**
A Code session can load servers that the user defined in Claude Code's own configuration. There are three places to look:

* `~/.claude.json`
* a project's `.mcp.json`
* servers added with `claude mcp add`

**Which origin has priority?**
Managed MCP servers come first and take precedence over the organization's plugins. Anything a user adds ranks below both the managed servers and the organization's plugins.